# Self-check: match the need to the Claude Code 2.1.83 feature

Each scenario has an answer in Claude Code 2.1.83 (March 25, 2026).

## Scenarios

1. A developer wants to find an error message that appeared much earlier in a long session.
2. A designer pastes two screenshots and needs to say which is the old layout and which is the new one.
3. The same designer asks Claude to copy a pasted screenshot into the repository.
4. An engineer uses direnv and wants Claude Code to react when the working directory or a file changes.
5. A site operator wants to recognize Claude Code's page fetches and allow them.

## Answers

1. Transcript search was the new tool. The developer opened transcript mode with `Ctrl+O`, pressed `/` to search, and used `n` and `N` to step through the matches.
2. Each paste inserted a chip of the form `[Image #N]` at the cursor, which allowed positional references such as "[Image #1] is the old layout and [Image #2] is the new one."
3. Claude became able to reference the on-disk path of clipboard-pasted images, which supported file operations like this copy.
4. Two hook events were added for reactive environment management: `CwdChanged` and `FileChanged`. Hooks run in response to such events, and direnv was the example use given for this pair.
5. The `WebFetch` tool began to identify itself as `Claude-User`. An operator could use that name to recognize Claude Code traffic and allowlist it via `robots.txt`.